**Q: My prompt cache keeps missing between turns and I've been diffing requests by hand. Can the API just tell me what changed?**

Cache diagnostics does this. It launched in beta on May 13, 2026, so your requests must include the `cache-diagnosis-2026-04-07` beta header. On the Messages request, pass `diagnostics.previous_message_id`, as in this fragment with a placeholder value:

```json
{
  "diagnostics": {
    "previous_message_id": "<previous message ID>"
  }
}
```

The API then reports a `cache_miss_reason`. That value explains where the prompt cache prefix diverged from the previous turn, which is the spot you have been hunting for manually.